**The Dependencies tab of `/sandbox` in Claude Code**

The Dependencies tab is the only tab the `/sandbox` panel shows when a program that Bash sandboxing needs is missing. It lists each program and marks the missing ones. On Linux, for example, it can list ripgrep, bubblewrap, socat and the seccomp filter. Install whatever is missing, then restart Claude Code. If the tab reports Ubuntu's AppArmor restriction, fix that restriction.